**Q: Which algorithm does Anthropic require for `name_hash` and `email_hash` on user profiles?**

The function is your choice, and you compute the hashes on your side. These two fields sit in `external_user_details` on a Claude Platform user profile, the record for one end customer. They let Anthropic see which of your user profiles have a name or an email address in common.

Consistency is what matters, since two values match only if they were computed the same way. Apply one function across all your user profiles, and treat case and whitespace identically each time. If one service lowercases an address before hashing and another doesn't, the same mixed-case address yields two hashes that won't match.